Anthropic's Helm chart is the Kubernetes route for deploying the tunnel stack, the software that runs inside your network and dials in with the tunnel token so that an MCP tunnel can reach your MCP servers. Installing with Helm supports both ways of authenticating to the Tunnels API: programmatic access through Workload Identity Federation, which is recommended, and the manual flow. Docker Compose is the alternative for a single host. MCP tunnels on Claude Platform are in research preview.